Support tickets at a language school keep mentioning echo, quiet microphones and blurry video. Lena, who maintains the school's Windows client, decides to add a preferences page with a sound check.

The Zoom Video SDK provides four Level 1 settings helpers that configure devices and behavior, as described in the Zoom plugin's hierarchy guide (anthropics/knowledge-work-plugins). `getAudioSettingHelper()` leads to `enableAutoAdjustMicVolume()`, `enableStereoAudio()` and `setEchoCancellationLevel()`. `GetAudioDeviceTestHelper()`, written with a capital G, leads to mic and speaker tests: `startMicTest()`/`stopMicTest()`, `startSpeakerTest()`/`stopSpeakerTest()` and `playMicTest()`. `getVideoSettingHelper()` leads to `enableHDVideo()`, `enableMirrorEffect()` and `setVideoQualityPreference()`. `getShareSettingHelper()` leads to `enableGreenBorderWhenSharing()` and `setShareScreenSetting()`.

Lena calls each getter on the root `IZoomVideoSDK` object, so her sound check begins like this:

```cpp
sdk->GetAudioDeviceTestHelper()->startMicTest();
```